**The planning-first workflow in Claude Code**

The planning-first workflow is a three-step approach that works well for complex features:

1. **Feed context.** Find the files relevant to the feature and ask Claude to read them.
2. **Plan.** Describe what you want built and have Claude plan a solution, specifically asking it not to write code yet.
3. **Implement.** Once the plan is solid, ask Claude to write the code.

In the last step, Claude Code builds on the context and planning it has already completed.